Before a client briefing, an independent security consultant was asked a pointed question: was Anthropic going to keep its verification effort for cyber work at its current size, or grow it? He wanted to answer with what the company had actually said.

The effort is named the Cyber Verification Program. On August 21, 2026, in its announcement of the Claude Mythos 5 model in Claude Security, Anthropic said it was "sharing plans to expand our Cyber Verification Program."

For the briefing, the consultant kept the wording close. Anthropic spoke of plans to expand, so he reported the expansion as planned as of that date and not as completed. He listed it beside the other items announced that day, including the public beta of Claude Mythos 5 for security teams on Claude Enterprise plans and a $35M fund to help secure open-source software.